A home-renovation planner built in Python has a ticket to trial context editing, a beta feature of the Claude API. The assigned developer's first idea is to attach a header to every request by hand in a wrapper function.

The Anthropic Python SDK has a dedicated place for this. Beta features are switched on by listing their beta header value in the `betas` field, and most are reached through the client's `beta` property. For context editing, the value is `context-management-2025-06-27`:

```python
from anthropic import Anthropic

client = Anthropic()

response = client.beta.messages.create(
    model="claude-opus-5-6",
    max_tokens=1024,
    messages=[{"role": "user", "content": "Hello, Claude"}],
    betas=["context-management-2025-06-27"],
)
```

Two things differ from an ordinary call: the method path is `client.beta.messages.create`, and `betas` holds the header value as a string in a list.